To stop a recipe-planning agent from tampering with its reference notes, a developer mounts a read-only volume over the folder where the notes appear. Now the job fails before the agent does anything.

The notes are a memory store in Claude Managed Agents (beta), running in a self-hosted sandbox. There your worker process creates each store's directory itself, such as `/mnt/memory/user-preferences`, when it claims a session. Mounting a volume at the store's path puts a directory there first, and the worker fails the work item if anything already exists at that path. Remove the mount.

The supported protection is to attach the store with `access: "read_only"`, which makes `write` and `edit` refuse changes and stops uploads. To keep the local files intact as well, disable `bash` for that agent and give it no custom tools or MCP servers that write to the sandbox's filesystem.